`subagents`, `workflows`, and `advisor` are the settings of the `multiagent_20261001` type in the Anthropic Terraform provider. They don't sit directly under an agent's `multiagent` argument. That argument takes an object with one key, the dated type name, and the three settings go inside it:

```hcl
multiagent = { multiagent_20261001 = { ... } }
```

With this type, a Claude Managed Agents agent can hand work to subagents, start workflow runs, and consult an advisor model.